**Defining reusable teammate roles in Claude Code**

To set up a teammate role once and reuse it, write a subagent definition. Placing a file such as `.claude/teams/teams.json` in a project won't work, because agent teams (experimental, requiring `CLAUDE_CODE_EXPERIMENTAL_AGENT_TEAMS=1`) have no project-level configuration and Claude handles that file like any other. Writing or changing the generated file by hand is also the wrong route, as it records live details including session IDs and tmux pane IDs. That file, which Claude Code creates on its own when the session starts, is the team config at `~/.claude/teams/{team-name}/config.json`.